An analyst split his week in Claude between Fable models and other models. An offer now lists a way to get usage back, and he expects his weekly meter to return to full across the board.

What he has is a Fable limit reset, one type of the limit resets that Claude occasionally gives to eligible plans, and it is more selective than he assumes. It returns only the weekly usage that he spent on Fable models. The weekly usage that went to other models remains counted. The five-hour limit is treated differently: if his account has one, the Fable limit reset refills it completely, including the share consumed by other models. He uses it in Settings > Usage by clicking "Reset for free" and confirming, and he can't take it back once it is used.